An engineer on a laptop that hasn't been updated in a while is trying a colleague's mod, a Claude Code add-on that redraws rows in the transcript. Her whole session ends with `Claude Code exited after an unrecoverable interface error`, while the colleague, on a newer release, sees only a one-line complaint.

The version can account for the difference. Before Claude Code v2.1.289, an error thrown while drawing a mod's `ui.render` output in a transcript row ended the session with that message. From v2.1.289, Claude Code instead writes a line such as `first-mod: ui.render (ToolUse) threw while drawn: <error>; the engine drew its own` and shows its usual content in that place.

She updates Claude Code to v2.1.289 or later. The mod's author still has to read the error and fix the value in the hook that caused it.